**Sampling versus direct access: two options for an MCP server**

Sampling is one of two options open to a Model Context Protocol (MCP) server that needs text generation. Consider a server whose research tool fetches information from Wikipedia and must then summarize it into a coherent report. With sampling, the server generates a prompt, and the MCP client, which already has a connection to Claude, makes the call and returns the results. The other option is direct access, in which the server itself asks Claude to summarize the Wikipedia results.